**Case study: a Ruby team sorts three workloads onto two surfaces**

A Ruby team building a catalog tool had three features to build with Claude and had to place each on either the Messages API or Claude Managed Agents (beta).

*Live help chat.* Replies had to appear as they were generated. The Messages API, Anthropic's primary surface, handles streaming chat alongside single requests, tool use, structured outputs, prompt caching, batch processing, and custom agent loops. The team chose it.

*Overnight product descriptions.* Nobody waits on these, so offline batch processing on the Messages API fit, at 50 percent cost. The chat feature reused a long prompt, so the team also planned prompt caching there.

*A long-running research agent.* This feature needed state and somewhere to run tools. Managed Agents targets that case: server-managed stateful agents, tool execution hosted by Anthropic, agent configs that persist, and a sandbox for each session. The team first checked platform support, because Managed Agents is not offered on every platform. Where it is missing, the alternative is the Messages API with tool use.

Throughout, Claude worked from the `claude-api` skill, an Agent Skill of API reference material. For the Messages API features it supplied Ruby SDK documentation (installation, quick start, common patterns, error handling), streaming details for chat UIs and incremental display, function-calling concepts and examples including the beta tool runner, and current model IDs, context window sizes, and pricing. Its guidance on frequent integration mistakes applied to both Messages API features. On caching it addressed stable prefix design, where to put breakpoints, and how to audit for invalidators that fail silently. The platform question for the agent was answered by the deployment constraints that the skill documents.